A developer maintains a bug-triage bot for a game studio on `claude-opus-5-6`. She wants careful reasoning about each crash log, yet she also wants the overall investigation to stay bounded. Her workaround has been lowering the effort setting, which changes the depth of each step when her real concern is the total amount of work.

Claude Platform has a separate control for each concern, and they complement each other. The effort parameter governs how thoroughly Claude reasons about each step. A task budget caps the total work Claude can do across an agentic loop, as an advisory token figure covering thinking, tool calls, tool results and output.

Both live in `output_config`, so she can keep effort high and bound the loop. In the Python SDK, with the beta header that task budgets require:

```python
output_config={
    "effort": "high",
    "task_budget": {"type": "tokens", "total": 64000},
},
betas=["task-budgets-2026-03-13"],
```